Before signing off on a draft, a model reviewer notices that the sales figure at the bottom of the regional table differs from the one under the product table. That mismatch fails a check written into the initiating-coverage skill, part of the equity-research plugin in Anthropic's financial-services repository.

In Step 2 of Task 2 (Financial Modeling), the skill tells Claude to verify the revenue model in three ways. The first check reads "Revenue by product total = Revenue by geography total = Total revenue," since both tables divide up the same sales. The second is that all percentages sum to 100%. The third is that growth rates are calculated correctly. The reviewer can repeat the same three checks. The repository's README says that every output is staged for human sign-off and that users are responsible for verifying outputs.